Sixty thousand stamps, each with a scanned image, need catalog entries for an auction house's website. The developer counts the requests, sees a number well under a hundred thousand, and assumes that the whole collection can go to Claude as one background submission. The assembled payload, however, comes to about 400 MB.

The Message Batches API, which processes groups of Messages API requests asynchronously, limits a single batch in two ways: up to 100,000 requests, or up to 256 MB. The stamp job passes the first limit and exceeds the second, because images make each request large.

The fix is to track both numbers while building the `requests` array in TypeScript. Before either total would cross its limit, the code submits what it has with `client.messages.batches.create()` and begins a new array. For this collection that means at least two batches, each with its own `id`.